Every Sunday night, a developer at an accounting-software company reruns several hundred test cases against a bookkeeping agent built on the Claude API, then reads the scores on Tuesday. Prompt caching is already on. Which change saves the most next without risking the scores?

For unattended agent work, batching through the Batch API is the second-largest free cost lever after prompt caching, where "free" means that spend falls and quality is untouched. Unattended work covers evaluation runs like this one, backfills, and scheduled jobs such as a recurring run of an issue-triage agent.

The Batch API takes 50% off every token, including cached ones, and results arrive at any time within 24 hours, which fits the gap between Sunday and Tuesday. One exception matters for agents: batching does not combine with Claude Managed Agents sessions, fast mode or message threads.